Content that originates with your application and content generated by Claude sit in different messages on the Claude API. Whatever the client supplies, including the `tool_result` blocks that report tool output, goes in messages with the `user` role. AI-generated content, including the `tool_use` blocks that request a tool, goes in messages with the `assistant` role. Messages carry their content as arrays of `text`, `image`, `tool_use` and `tool_result` blocks.